**The meaning of `thread_continue_in_flight`**

With `thread_continue_in_flight`, the Claude API signals that a different continue request from the same response `id` hasn't finished yet. The status is 400, and the error belongs to message threads (beta), where a continue request sends only new messages plus `previous_message_id`. Most often the unfinished request is an earlier attempt from the same client. Either wait for it to complete and use its response `id` for the next turn, or replay by sending the full conversation in a new create request.